Arize AI, Langfuse, and Splunk share a trait among Anthropic's partner platforms for Claude OpenTelemetry traces: each pairs observability with evaluation. Arize AI is a unified observability and evaluation platform for AI. Langfuse is an open-source platform for agent observability and evaluation. Splunk is used to observe, evaluate, and secure agents. All three can receive the OpenTelemetry traces that the Claude API and the Anthropic SDK generate for Messages API requests, tool uses, and Managed Agents sessions.